A regional bus operator has spare servers at its depot and plans to run its timetable-adjustment agent there. The design draft gives every session three attachments: a ridership export, the scheduling repository on GitHub, and a memory store of planner preferences.

Running on those servers means a self-hosted environment in Claude Managed Agents (beta), one whose `config` is `{"type": "self_hosted"}`. Such an environment accepts a single session resource type, `memory_store`, and accepts it at session creation. A `file` resource is rejected there, and so is a `github_repository` resource.

Only the planner preferences survive as a session resource, and they belong in the `POST /v1/sessions` request that creates the session. The export and the repository cannot be attached with AddResource (`POST /v1/sessions/{session_id}/resources`), so the draft needs revising before the build starts.